Running Terraform by hand against the Claude API takes no profile variable. The Anthropic Terraform provider picks up the active profile, and a profile becomes active each time you sign in with it. One command therefore prepares a terminal session, provided that no higher-priority credential like `ANTHROPIC_API_KEY` is exported:

```bash
ant auth login
```